A shipping-quote tool returns a paragraph of free text, and Noor's model-written script needs a price and a delivery date from it once per run. Her regular expressions keep breaking.

Her host uses programmatic tool calling in the Model Context Protocol (MCP), where model-written code calls tools in a sandbox. For a tool with no `outputSchema`, the host can expose a helper:

```typescript
extract(value, ExpectedType)
```

The helper is host-brokered. It goes through the same stub-interception path as MCP tool calls, so the sandbox never opens a network connection. The host routes it to a small model, for example Claude Haiku or Gemini Flash, to coerce the value into `ExpectedType`.

It is meant for single-shot calls outside loops, which matches Noor's case. It adds latency to each call and can hallucinate or drop fields, so the result must be validated against `ExpectedType` before use.